**`permissions.disableBypassPermissionsMode` and `disableAutoMode` in Claude Desktop**

`permissions.disableBypassPermissionsMode` set to `"disable"` prevents users from enabling Bypass permissions mode, and `disableAutoMode` set to `"disable"` makes Auto mode unavailable in the mode selector. Placing either key in managed settings keeps users from overriding it. When one is set in the managed settings in force on the local machine, a Claude Desktop SSH session's mode selector doesn't offer that mode, whatever the remote host sets.

```json
{
  "permissions": { "disableBypassPermissionsMode": "disable" },
  "disableAutoMode": "disable"
}
```